`events`, the list argument of `client.beta.sessions.events.send` in the Python SDK, carries a follow-up message to a session that already exists on a self-hosted Claude Managed Agents server. Place the call inside an open stream block, since a stream hands over only the events that occur after it opens.

```python
with client.beta.sessions.events.stream(session_id) as stream:
    client.beta.sessions.events.send(
        session_id,
        events=[
            {
                "type": "user.message",
                "content": [
                    {"type": "text", "text": "Summarize what you did in one sentence."}
                ],
            },
        ],
    )
```